Enterprise Frontier Safeguards (EFS) and zero data retention (ZDR) on Amazon Bedrock change how a cloud account gets linked to an Anthropic organization: the link is started from AWS. EFS has its own procedure, Enterprise Frontier Safeguards on Amazon Bedrock, and ZDR for end customers has another, Set up ZDR for your end customers. A company that wants ZDR for its own use asks its Anthropic account team how to start.